For metric scores to appear in a full eval report from the claude-api skill, the runner has to emit its grading result as a dict that maps each metric id to a number. Any other shape leaves dashes in the Eval table's metric columns, which should be numeric for passing and failing cases alike. The field in question is `grade`, and its required form is `{metric_id: number}`.